`GoogleCloudBackend` won't resolve in the Java service of a drone-survey company, even though `anthropic-java` is in the Gradle file. A teammate on the Rust image-ingest daemon is about to start the same integration and asks what to add.

Both are using the beta SDK client for Claude Models on Google Cloud (Anthropic managed), the Claude API reached through a Google Cloud project. Java takes two dependencies, whether the build uses Gradle or Maven, and the service has only the first:

```kotlin
implementation("com.anthropic:anthropic-java:3.27.0")
implementation("com.anthropic:anthropic-java-google-cloud:3.27.0")
```

In Maven, both use the group ID `com.anthropic`, those artifact IDs, and version `3.27.0`. Rust, where the client is `google_cloud::Client`, takes two commands: one adds `anthropic` with the `google-cloud` feature, and the other adds `tokio`.

```bash
cargo add anthropic --features google-cloud
cargo add tokio --features macros,rt-multi-thread
```